An engineer in Munich set his Claude language preference to German some time ago and assumes he can simply start speaking German when he tries a spoken conversation. That assumption fails for two reasons that Anthropic spelled out with the July 23, 2026 update to voice mode in the Claude apps. First, Claude doesn't automatically detect the speaker's language in voice mode. Second, previous language settings do not carry over, so the language must be set specifically for voice mode. He has two ways to make the switch from English. He can tell Claude out loud to change to German, or he can select German from the language picker in voice settings. German is among the listed languages and is available on every plan.